Featurebase is a plugin listed in the Claude marketplace. It connects Claude to Featurebase, and its listing names five kinds of workflow that the connection is meant for: customer support, feedback, CRM (customer relationship management), tickets and help center work. The listing describes the plugin in one line: "Connect Claude to Featurebase for customer support, feedback, CRM, tickets, and help center workflows."